**Q: My daughter's school uses Amira. Does what she says while reading end up training some company's AI model?**

A: According to Ran Liu, Chief AI Scientist at Amira Learning, it is not used to train any public AI models or third-party foundation models, nor shared with them. Liu said in Anthropic's case study that "Amira operates on private, secure AI systems. The data students generate stays within our secure infrastructure and is not accessible by external AI providers." Liu stressed how critical this is when developing technology for young students. These are Amira's own statements about how its reading tutor handles student data.